**Decision guide: incomplete configuration in `/policy-redraft`**

The `/policy-redraft` skill, part of the regulatory-legal plugin in Anthropic's claude-for-legal repository, drafts a marked-up fix for a gap between a policy and a regulation and delivers it as a Policy Redraft Memo. It looks up the policy library index and the policy owners in this file:

```
~/.claude/plugins/config/claude-for-legal/regulatory-legal/CLAUDE.md
```

A fallback applies whenever a value the skill needs is empty or still reads `[PLACEHOLDER]`. The instructions to Claude branch as follows.

**If the needed values are populated,** Claude proceeds and says nothing about config.

**If no policy owner is set,** Claude still produces the redraft. The reviewer note at the top of the memo then carries this message: "No policy owner is set for [policy] in `## Policy library`. Assign one with `/regulatory-legal:cold-start-interview --redo` so the approval path is routable."

**If the policy library is empty and the gap names no specific policy,** Claude stops and asks: "I need the current policy text to redraft. Paste the text of the affected policy, or point me at the file." Both conditions must hold for this fallback to apply.

The two fallbacks end differently. A missing owner leads to a finished memo with a note, while an empty library combined with an unnamed policy halts the work until the user supplies text.

A missing owner also affects how the memo ends. The memo closes with a next-steps decision tree of numbered options, and Claude is told to customize them to what the redraft actually produced. When the owner isn't set, option 3 (escalate) gets specific. When the status of the rule could not be verified, option 2 (get more info) moves up.